One batched security-search call, not a separate call for each ticker, is how a household's positions get resolved before they are entered into a newly built saved portfolio on an analytics platform such as BlackRock Advisor Center. Every current holding passes through that search first, and only then is it keyed into the portfolio. The instruction applies only when a new portfolio is being built, and it comes from `/pre-meeting`, the meeting prep skill of the Claude for Financial Advisors plugin published by Anthropic.